For a task in the Claude tab to offer the **Skip all approvals** mode on Claude Desktop on third-party (3P), where an organization configures its own inference provider, two conditions must hold. The app has to be Claude Desktop 20.3155.0 or a later version, and an administrator has to assign the value `true` to the setting `skipApprovalsEnabled`.